**The "Document plugin file structure" practice**

"Document plugin file structure" is one of the best practices that the plugin-dev plugin's command-development reference gives for Claude Code plugin commands. It recommends an HTML comment inside the command's Markdown file that lays out the plugin's scripts, templates and config directories beneath `${CLAUDE_PLUGIN_ROOT}/`, the variable for the plugin's absolute path.

```markdown
<!--
Plugin structure:
${CLAUDE_PLUGIN_ROOT}/
├── scripts/analyze.js  (analysis script)
├── templates/          (report templates)
└── config/             (configuration files)
-->
```